**Briefing: the Nooks plugin in the Claude marketplace**

*Where it is listed.* Nooks appears as a plugin in the Claude marketplace, at claude.com/marketplace/plugins/nooks. The page carries an "Add to Claude" link, which opens in a new tab.

*How the product is described.* The marketplace listing introduces the product in one sentence, calling Nooks "the Revenue Agent Platform where human sellers and AI agents work together to drive pipeline and win more deals." That sentence names two kinds of participant, human sellers and AI agents, and two aims, driving pipeline and winning more deals. The wording is the listing's own characterization of Nooks.

*What the plugin is for.* According to the listing, a person who uses Nooks can put questions to Claude about three subjects:

- their deals
- their calls
- their pipeline, the sales term for prospective deals in progress

*What the answers rest on.* The listing says that these questions are handled in Claude and grounded in the user's Nooks data. Its exact invitation reads: "Ask about your deals, calls and pipeline in Claude, grounded in your Nooks data." Claude is therefore the place where the question is asked, and the user's data in Nooks is the stated basis for the answer.